A technical blogger published a sample for a fast, no-reasoning email subject generator on Claude Haiku 5.5. One reader reported a 400 error from the unmodified code, while everyone else ran it fine. The sample had a leftover beta header from another experiment, and that reader's organization is HIPAA-enabled.

Turning off thinking was not the problem. On the Messages API (`/v1/messages` with `thinking`), that feature is HIPAA eligible. The header was `thinking-display-titles-2026-12-01`, the beta header for thinking titles, which are not HIPAA eligible. When a HIPAA-enabled organization sends a request carrying it, the API returns a 400 error.

The blogger's fix is to delete that beta header from the sample and keep `thinking={"type": "disabled"}`, which Claude Haiku 5.5 accepts at `high` effort or lower.